**Bash script here. I want every bit of text from a Claude reply, not only the first chunk. What filter does that?**

Iterate over `content` and keep the text blocks. In a Claude Messages API response, `content` is an array of blocks, and each block has a `type`. Getting all the text means filtering that array to `type == "text"` and printing the `text` field of each match. With the JSON from your cURL call stored in `response`:

```bash
echo "$response" | jq -r '.content[] | select(.type == "text") | .text'
```

`.content[]` walks the array, `select` drops blocks of any other type, and `-r` removes the JSON quotes from the output.